Websites time out, package installs fail, and a hobbyist running a board-game rules agent on k3s concludes that the sandboxes are sealed. One path remains untested: ping.

Some network plugins, kube-router in k3s among them, let pings bypass network policies. On such a cluster, code in a sandbox of self-hosted Claude Managed Agents can put data in a ping to any address. This holds for `closed`, `gateway`, and `publicInternet` alike, since no `egress.mode` value stops it.

The test uses two running sandbox pods in which no session has run a command:

```bash
kubectl -n cma exec <first-pod-name> -c worker -- ping -c 2 -W 2 <second-pod-address>
```

Pings are blocked only when the output says `100% packet loss`. An answer means that echo requests need dropping on each sandbox node. Any other error proves nothing, so fix it and run the test again.